**Q: Before my client does anything else, can it find out what an MCP server offers? Is that step mandatory?**

It can, and it's optional. In Model Context Protocol (MCP) version `2026-07-28`, the client calls `server/discover`, and the server responds with the protocol versions it supports along with its capabilities. Examples of server capabilities include tool support, resource subscriptions and prompt templates.

Clients may make this call ahead of any other request when they want up-front capability discovery, but nothing forces them to; a client can go straight to its regular requests. On the server side, the response to `server/discover` is where capabilities are advertised.